# Choosing filters when listing memory stores on Amazon Bedrock

`GET /anthropic/v1/memory_stores`, the Claude API's beta List Memory Stores (Amazon Bedrock) endpoint, returns a page of memory stores sorted from newest to oldest. Its filters are all optional query parameters, and the right one depends on the question being asked.

| Question | What to send |
|---|---|
| What was created most recently? | No filter, and read from the top of the first page |
| What was created since a given time? | `created_at[gte]` |
| What was created up to a given time? | `created_at[lte]` |
| Which stores did I create? | `created_by_me=true` |
| What exists, archived or not? | `include_archived=true` |

**Time windows.** Both time filters take a date-time string such as `2026-03-15T10:00:00Z`. A store created at exactly that instant passes either one, because `created_at[gte]` means at or after and `created_at[lte]` means at or before.

**Filter by creator, or label by creator.** The name `created_by_me` appears twice. As a query parameter it defaults to false, and setting it to true narrows the list to the caller's own stores. As a response field it appears on each item, true if the caller making the list request created that store and false if not. Use the parameter when other people's stores are of no interest. Leave it off and read the field when you want the full list with your own stores marked.

**Archived stores.** A plain request omits them, since `include_archived` is false by default. Set it to true whenever archived stores belong in the answer.